A market-research firm sorts open-ended survey answers with Claude, and a new hire spots what looks like a contradiction. One cost plan in the team's notes tries other models early, while another says to touch the model last.

Both plans are right, for different circumstances, and the difference is deliberate. With an eval (a scored quality test), the team can detect that a stronger model at lower effort is the cheaper combination, so the eval-driven search puts the model × effort walk early, after checking cache health and auditing the prompt. Without an eval, a model swap is the riskiest change, so the checklist runs caching, input trim, agent-loop hygiene, output, batch, effort, and only then model.

The firm has a labeled answer set that scores each run, so it follows the eval-driven order and measures model and effort together.